**How do I check what was mounted in a Managed Agents session, and what the agent changed or produced?**

Look at the Resources tab of the Inspector, the side panel in the Claude Console's session viewer for Claude Managed Agents (beta). Mounted files, repositories and memory stores appear there at their container paths. For memory stores, you see the memories each one holds and the changes this particular session made to them.

The tab covers output as well. Files that the agent wrote to `/mnt/session/outputs` are listed, along with the skills attached to the session's agents.